**Q: We changed a tag, but the local session I get from the Claude Compliance API still shows the old value. And a few other sessions have no tags at all. Is something broken?**

Both results are expected. The `tags` field holds the tags that the session's latest retained inference call was sent with, as a map from each tag key's text to its value's text. Because it reflects that one call, a tag change shows only after the session makes its next call.

An empty `tags` map has two possible causes: the latest retained call had no tags, such as a call made in a project, or the organization's tags aren't served.